**The app on another machine can't connect**

A recipe-planning startup starts its agent server on one virtual machine. Requests from that machine succeed, but the web backend on a second machine can't get through.

This is the default behavior of the server in self-hosted Claude Managed Agents, the setup in which you run the server yourself. It accepts API requests on one address and port, by default `127.0.0.1:8400`, which only the same machine can reach. To change the address and port, set `server.addr`. The startup needs an address there that its backend can reach.

The server can open two more listeners: a Prometheus metrics endpoint, and a listener for the egress gateway, an optional proxy between sandboxes and the internet. Each opens only if you turn it on. The console webpage adds no separate port, because it shares the address and port of API requests.